Late on a Friday, the on-call engineer for a chess-coaching app needs to look at one misbehaving session of its Claude agent. She remembers the rule "CLI for the control plane, SDK for the data plane" and assumes that sessions can only be reached from application code, so she starts writing a one-off program.

That program is unnecessary. The Anthropic CLI, `ant`, exposes every Claude API resource as a shell subcommand, sessions included, and it hits the same API as the SDKs. The rule is a convention about where a call lives. Static resources such as agents and environments are usually managed with `ant` from the repository, CI or a terminal. Dynamic ones, sessions and events, are usually driven from application code through the SDK. Neither tool is limited to its side, so a terminal check on a session is possible, and so is SDK code that touches an agent.